The `anthropic_access` activity in the Claude Compliance API feed (`GET /v1/compliance/activities`) records that an Anthropic employee accessed customer data under a permitted access reason. The `reason_code` field gives that reason as `"incident_response"`, `"safety_review"` or `"unspecified"`. The optional `accessed_at` field is a date-time string, or null, stating when the data was accessed.

```
GET /v1/compliance/activities?activity_types[]=anthropic_access
```